**Half our people use Cowork and half use claude.ai, on all kinds of machines. Does each app need its own Inference hooks plugin, and could someone dodge the check by skipping the install?**

No plugin exists to install, so there is no install to skip. For Claude Enterprise organizations, Inference hooks execute on Anthropic's servers, at the point after a request has left the client and before the model runs. That placement means your AI security server, the HTTPS service that returns allow or deny verdicts, is consulted uniformly for every governed request across all Claude products in your organization. Nothing is deployed to user devices.

One part has narrower reach: file checks, which are in beta, also run on Anthropic's servers but cover only some uploads on claude.ai.